**Worked example: moving Claude API logs from the console to pino**

A TypeScript service calls Claude through `@anthropic-ai/sdk`, and the rest of the application logs with pino. No logger has been set on the client, so the SDK writes its messages to `globalThis.console`. The goal is to route them to pino.

The first attempt uses the `logger` client option, which accepts most logging libraries, among them pino, winston, bunyan, consola, signale and @std/log:

```typescript
import pino from "pino";

const logger = pino();

const client = new Anthropic({
  logger: logger.child({ name: "Anthropic" }),
  logLevel: "debug"
});
```

No debug lines appear, because two filters sit in a row. The SDK applies `logLevel` first and hands over only the messages that pass it. The logger then applies its own level and can hide more. Here the SDK sends everything, but pino starts at `"info"`, which discards debug messages.

The second attempt opens both filters:

```typescript
import pino from "pino";

const logger = pino({ level: "debug" });

const client = new Anthropic({
  logger: logger.child({ name: "Anthropic" }),
  logLevel: "debug"
});
```

All SDK messages now reach pino. The reverse mistake also hides output: if `logLevel` stays at its default of `'warn'` and `ANTHROPIC_LOG` is not set, pino receives only warnings and errors, whatever its own level is.

One difference from the console remains. Pino is among the loggers that print only the message text, so request and response headers and bodies don't show up. The default logger does print headers and bodies, although Node.js and Bun shorten nested values, so the `messages` field of a request appears as `[Array]`.